**Proving authorship before an unattended plugin delete**

Members and administrators add plugins in claude.ai, those plugins show up in the Claude Enterprise Plugins API inventory, and a delete destroys them permanently, including versions contributed by others. An unattended script therefore needs proof that its pipeline made the plugin and uploaded all of its versions, across all pages. The Python SDK fetches further pages automatically:

```python
import anthropic

client = anthropic.Anthropic()
for version in client.organization.plugins.versions.list(
    "plugin_01Hq3vX8kZcN2mB7pR4tY9wL", limit=50
):
    print(f"{version.id}: {version.created_by}")
```

The proof is `created_by`: an `api_actor` carrying one of the pipeline's `api_key_id` values, on the plugin and each version. A `null` or anything else blocks the delete.